To check whether his search returned the right passages, a technical writer has been comparing passage text by eye. He wants an automatic way to decide that a fetched passage is one of the expected ones.

In the Claude Cookbook guide "Retrieval augmented generation", the Python function `evaluate_retrieval` matches retrieved chunks (pieces of documents) to the ground truth by link rather than by text:

```python
retrieved_links = [
    chunk["metadata"].get("chunk_link", chunk["metadata"].get("url", ""))
    for chunk in retrieved_chunks
]
correct_links = set(item["correct_chunks"])
true_positives = len(set(retrieved_links) & correct_links)
```

For every chunk, the code reads `chunk_link` from the metadata, falls back to `url`, and uses an empty string when neither exists. Each evaluation item lists its expected links under `correct_chunks`. True positives are the links present in both sets, so the links he stores in chunk metadata must be the same strings as those in his evaluation data.